**My plan was for the lead agent to concatenate whatever the reviewers report and return it. Anything wrong with that in Claude Managed Agents?**

It skips the lead's main job. In the specialist pattern for code changes in Managed Agents multiagent sessions (beta), the lead, meaning the coordinating agent, is more than a relay. It makes the code change itself, sends one review brief to several read-only reviewer threads, and hands a test-writer agent a self-contained brief. When the reports arrive, the lead removes duplicate findings and checks every finding against the actual code. The fix and the final summary stay with the lead too. Put these duties in the lead's `system` prompt. The test writer's brief has to stand alone because each thread has its own conversation history: include the module path, the behavior to pin down and the test command.